The MCP SDK Working Group has three success criteria for its work on the official Model Context Protocol (MCP) SDKs. First, all official SDKs have a published tier and a passing conformance run on their default branch. Second, Tier-1 SDKs ship support for each released specification version within the timeline their tier requires. Third, decisions on tier advancement and relegation are recorded with their rationale in GitHub Discussions.